Following a redirect during a token request could pass an OAuth client secret along to a different address. A Rust application that fetches gateway tokens for the beta Anthropic Rust SDK avoids this by giving the client-credentials exchange an HTTP client that follows no redirects. Here `oauth` is a client from the `oauth2` crate (`cargo add anyhow oauth2`), pointed at an endpoint such as `TokenUrl::new("https://auth.example.com/oauth/token".into())?`:

```rust
let http = reqwest::Client::builder()
    .redirect(redirect::Policy::none())
    .build()?;
let request = oauth.exchange_client_credentials();
let token = request.request_async(&http).await?;
```

The setting responsible is `redirect::Policy::none()`.